# What Cowork's OpenTelemetry events can tell an organization

Cowork, part of the Claude apps, can export events about its activity through OpenTelemetry (OTel), an open protocol for telemetry. Monitoring is available on Team and Enterprise plans, and sessions that run on a user's computer need Claude desktop app version 1.1.4173 or later. The exported events support three common kinds of analysis.

The first is tool usage. Tool result events show which tools are used most often, how frequently they succeed, how long they take on average, and what patterns appear in their errors.

The second is cost. Every API request to Claude produces an `api_request` event with a `cost_usd` attribute, the estimated cost in USD. Tracking it over time reveals usage trends across users and teams, and grouping by `user.account_uuid` or `organization.id` gives per-user or per-team breakdowns. These values are approximations. The billing dashboard holds the official billing data.

The third is performance. API request durations and tool execution times, tracked together, show where the bottlenecks are.

How far each analysis can go depends on the logs backend that stores the events. Log aggregation systems such as Elasticsearch and Loki provide full-text search and log analysis. Columnar stores such as ClickHouse support structured event analysis and complex queries. Observability platforms such as Honeycomb and Datadog offer advanced querying, visualization, and alerting. An admin who mostly wants to sum `cost_usd` by user is asking a structured question, while an admin who wants to be notified when request durations rise needs alerting.